One extra line turns the basic beta skeleton of the Anthropic C# SDK into a request for a tool feature. The beta `MessageCreateParams`, sent to the Claude API with `client.Beta.Messages.Create`, already sets `Model`, `MaxTokens`, `Betas` and `Messages`. The added line supplies an array of tools:

```csharp
Tools = new BetaToolUnion[] { new BetaSomeTool { ... } },
```

The class inside the braces is a stand-in and has to be swapped for the real beta tool class of the feature; the advisor tool's class, for instance, is `BetaAdvisorTool20260301`. The property is `Tools` and the array's element type is `BetaToolUnion`.